A continuation, in a Claude fallback credit retry (beta, `fallback-credit-2026-07-01`), is an `assistant` message built from the refused response's content blocks so that another model can carry on the partial answer. This Python SDK function removes `tool_use` blocks and strips trailing whitespace from the last block when it is text. The result is appended to the original messages and sent with the refusal's credit token.

```python
def continuation(content):
    blocks = [block for block in content if block.type != "tool_use"]
    if blocks and blocks[-1].type == "text":
        blocks[-1] = blocks[-1].model_copy(update={"text": blocks[-1].text.rstrip()})
    return {"role": "assistant", "content": blocks}

retry_messages = [*messages, continuation(response.content)]
```